The `anthropic-beta: ce-plugins-2026-09-01` header is accepted on Claude Plugins API requests such as Create Plugin Version (`POST /v1/organizations/plugins/{plugin_id}/versions`), but it is not required. A request that omits it must send the `anthropic-version` header, for example:

```bash
-H 'anthropic-version: 2026-10-21'
```

The Plugins API is open only to Claude Enterprise organizations, and it is closed to Claude Console organizations and to organizations with HIPAA readiness enabled.